A help-desk software vendor serves Claude through more than one cloud. Its architect wants no-retention handling for some clients and assumes that one layout will work everywhere. It won't, because zero data retention (ZDR) for end customers, the vendor's own clients, has a different scope on each platform:

| Platform | Scope of ZDR |
| --- | --- |
| Claude Platform | A workspace |
| Claude Platform on AWS | A workspace |
| Claude Models on Google Cloud (Anthropic managed) | A workspace |
| Amazon Bedrock | A whole AWS account |
| Claude Models on Google Cloud (Google managed) | Can cover a whole Google Cloud project |
| Microsoft Foundry | Can cover a whole subscription |

On Claude Platform, the vendor can therefore divide clients by workspace. On Amazon Bedrock the unit is larger: the vendor sets up ZDR for each AWS account that serves its end customers, and traffic that shouldn't get ZDR goes to an account without it.